Priya builds a travel-booking assistant and wants Claude to work with web pages. She has started hand-writing a dozen custom tool definitions, each with its own name and JSON schema, for clicking, scrolling and opening tabs.

The Claude Messages API (`POST /v1/messages`) offers a browser toolset that declares the whole browser tool family with a single entry in the `tools` array. Its `type` is `browser_toolset_20260801`, and unlike her custom tools it carries no `name`:

```json
[
  {"type": "browser_toolset_20260801"}
]
```

Two more fields are accepted, both optional: `cache_control` and `configs`. The `configs` field holds overrides for members, the individual parts of the family such as `navigate` or `scroll`. Any member she disables there is removed from the schema that the model is served.